**How to check a Zoom scope list verb by verb**

A draft list of granular OAuth scopes for a Zoom app can be checked against the reference in the oauth skill of the partner-built Zoom plugin (anthropics/knowledge-work-plugins), which gives the scopes for each API endpoint. These steps cover four endpoint families: channel permissions, channel playlists and channel videos in Zoom Video Management, and knowledge management articles in Zoom Virtual Agent. Every scope named here is also listed with an `:admin` suffix.

1. **Check the read scopes.** List channel permissions should show `video_mgmt:read:list_permissions`, List channel playlists `video_mgmt:read:list_channel_playlists` and List channel videos `video_mgmt:read:list_channel_videos`. Articles have two read scopes: `zva:read:list_km_articles` for Get articles and `zva:read:km_article` for Get article.

2. **Check the write scopes.** In these four families, Create and Add endpoints map to `write`. Look for `video_mgmt:write:permissions` (Create channel permissions), `video_mgmt:write:channel_playlists` (Add channel playlists), `video_mgmt:write:channel_videos` (Add channel videos) and `zva:write:km_article` (Create article).

3. **Check the update scopes.** Update channel permissions uses `video_mgmt:update:permissions`, and Update article uses `zva:update:km_article`. Channel playlists and channel videos have no update endpoint listed.

4. **Check the delete scopes.** The four are `video_mgmt:delete:permissions` for Delete channel permissions, `video_mgmt:delete:channel_playlists` for Delete channel playlists, `video_mgmt:delete:channel_videos` for Delete channel videos and `zva:delete:km_article` for Delete article.

5. **Handle Channel actions separately.** When the app calls this Zoom Video Management endpoint, there is no dedicated scope to find. It is listed with the same pair as Update channel:

```
video_mgmt:update:channel
video_mgmt:update:channel:admin
```